`host.sh` is the Agent Battle script behind hosting option D, the fallback that needs no cloud account at all. Found in the `agent-battle` directory of anthropics/cwc-workshops, it runs the workshop's event server on the current machine behind a cloudflared quick-tunnel. It works, but the URL changes if the tunnel ever dies, and the event server README calls that the failure mode the whole architecture exists to avoid. The script is meant for practice or as a day-of emergency fallback.